**Q: `CLAUDE_CODE_EXTRA_BODY` is exported in my shell. Do background sessions pick it up or ignore it?**

They pick it up as of Claude Code v2.1.206. `CLAUDE_CODE_EXTRA_BODY` is a request-body override, and in v2.1.206 an override exported in the dispatching shell began reaching background sessions. Earlier versions ignored it for those sessions.

The condition to note is the location: the variable has to be exported in the dispatching shell, meaning the shell from which the background session is dispatched. Background sessions are full Claude Code conversations that run without a terminal attached, and you dispatch and manage them in agent view, opened with `claude agents`, which is in research preview.